**Q: My Claude Code deny rule `Agent(model:opus)` didn't fire when the call used a full model ID. Doesn't Claude Code resolve aliases first?**

It doesn't. For a `Tool(param:value)` rule, which denies or prompts for a call based on one input parameter, Claude Code compares your value against the literal input Claude sends, before any normalization. `Agent(model:opus)` therefore matches the alias `opus` but not a full model ID. To see the values Claude actually sends, run `claude -p` with a prompt that calls for the tool and look for its `tool_use` block:

```bash
claude -p "Use a subagent on Opus to list the test files" --output-format stream-json --verbose
```

Skills are the exception. A `Skill(skill:<name>)` deny rule matches the skill under any of its names, such as its alias or display name.